**I'm new to GitHub Actions, and my Claude step isn't doing what I expected. How can I get more detail out of it?**

Turn on debug output with the `--debug` argument. The Claude Code GitHub Action takes it through `claude_args`, the input that passes CLI arguments along to Claude Code:

```yaml
- uses: anthropics/claude-code-action@v1
  with:
    claude_args: "--debug"
```

When your step already passes other arguments, add `--debug` to the existing string, for example `"--max-turns 5 --debug"`. If the trouble is an authentication error, first test your API key or OAuth token locally with `claude` to confirm that it's valid before you debug the workflow.